**Each case in my Claude API eval has a `tags` list and a baseline score. Which one should drive the train/test split?**

The tags, and only for stratification. When an eval will be hillclimbed (tuned over repeated rounds) with a split, draw that split at random, stratified by `tags[0]`, the first tag on each case. Baseline scores get no role in assigning cases, since train and test must represent the same population. The scores do serve as a check afterwards: compare the baseline mean of train with the baseline mean of test. If the two agree within noise, proceed. If they differ by more than noise, re-draw the split before round 1 begins.